**A policy plugin option that an embedding app can switch on**

An app that embeds Claude Code gained the ability, in release 2.1.328 (November 19, 2026), to turn on an option of the policy plugin. Managed settings from an admin kept precedence over whatever the app chose. The option in question is named `allowManagedModsOnly`.